A researcher paying from a small personal budget sees that a sample test suite has only nineteen tasks and assumes that means nineteen requests to the model.

The count is higher. The support-desk runbook in the GitHub repository anthropics/single-agent-loop-kit warns that live runs spend real tokens, and that one pass over the nineteen tasks is around a hundred model calls. The system being tested is a router in front of six specialist subagents for Tamberwick Home, a made-up appliance retailer.

The tasks also differ in cost. The three diagnostics tasks that reach the device log are the expensive ones, since the log is 900 lines. Before committing to the full run, he follows the runbook and makes two paid probe calls, the light task `t08` and the heavy task `t09`, to get real token counts.